Founders can read interview data as saying what they want to hear rather than what is actually there. One check on this has two steps and starts after a batch of customer interviews is complete. First, all the notes go through Claude Cowork, Anthropic's workspace for research and analysis built from a user's files, to bring out recurring themes, contradictions, and the strongest signals in both directions. Second, the synthesized output returns to Claude, which is asked to flag where the founder's own interpretation may be wishful pattern-matching. Anthropic's Founder's Playbook recommends this sequence.